Claude Sonnet 5.5 is the sole model on the Claude API that accepts this way of turning thinking off:

```json
{"thinking": {"type": "between_tools"}, "output_config": {"effort": "high"}}
```

Three conditions apply. Effort must be `high` or below, since `xhigh` and `max` give a 400. No other `thinking` field may be present, and effort cannot change per message. Sending `disabled` to Claude Sonnet 5.5 returns a 400 beginning `To turn thinking off on this model, send "thinking": {"type": "between_tools"}`. An alternative is to keep thinking on at a lower effort. Other models return a 400 for `between_tools`.